Lifting a hold too early carries spoliation exposure, because the people who were preserving material may start deleting it once the hold ends. Three conditions are therefore confirmed first: no appeal is pending, the matter is unlikely to reopen, and the statute of limitations has passed on related claims. This check, usually made at matter close, precedes the `--release` mode of the legal-hold skill in Anthropic's litigation-legal plugin, which is published in the claude-for-legal repository.